**A pairing conversation about memory versions**

Two engineers were looking at a memory store for Claude Managed Agents, the public-beta feature (header `agent-memory-2026-07-22`) that keeps small text files, called memories, across sessions.

**Nadia:** I planned to copy each file into a backup table before we change it, so we can audit edits.

**Tom:** The store already records that. Any create, update or delete writes an immutable snapshot, a memory version with a `memver_...` ID. Auditing and rollback are what those snapshots are for.

**Nadia:** My Python test called `memories.retrieve` and showed only the latest text.

**Tom:** That call gives you the head and nothing older. The versions keep building up while the memory exists, and you read them through `client.beta.memory_stores.memory_versions`. Try this sequence:

```python
mem = client.beta.memory_stores.memories.create(
    store.id, path="/notes/build.md", content="Run the linter first."
)
client.beta.memory_stores.memories.update(
    mem.id, memory_store_id=store.id, path="/notes/ci.md"
)
client.beta.memory_stores.memories.delete(mem.id, memory_store_id=store.id)
```

**Nadia:** The middle call only renames the file. Does that count as a change?

**Tom:** It does. The first call, at a new path, records `operation` `"created"`. The rename records `"modified"`, the same value you get for new `content` or for changing both at once. The last call records `"deleted"`.

**Nadia:** So a deletion is an event in the history as well.

**Tom:** Yes, it gets its own version.

**Nadia:** Our agent never calls `memories.update`, though. It edits files in the mounted directory with its file tools.

**Tom:** An agent-side write to the mount during a session also produces a `"modified"` version, so those edits are covered.